An online bookshop runs a support assistant, and a developer wants to try a terser tone on a single test conversation while customers keep getting the usual behavior. Her first idea is to clone the whole assistant for the experiment. Claude Managed Agents offers a narrower route. The settings `model`, `system` and `tools` are set on the agent object, the persisted definition created with `POST /v1/agents`. A session, which is one stateful interaction with that agent, can override them, and the override holds for that session only. She starts a test session that references the existing agent by ID and overrides `system` with the terser prompt. The agent object keeps its original prompt, so other sessions that reference it without an override still use the shop's standard tone.